**The analysis.json file in skill-creator**

The skill-creator plugin, published in the GitHub repository anthropics/claude-plugins-official, creates skills, improves them and measures their performance. One of its measurements is a blind comparison, in which a comparator judges two outputs labeled A and B and picks a winner. A post-hoc analyzer produces its own file about that result, `analysis.json`, which is located at `<grading-dir>/analysis.json`.

The file is a single JSON object with six top-level keys. In the order that the schema sample lists them, they are `comparison_summary`, `winner_strengths`, `loser_weaknesses`, `instruction_following`, `improvement_suggestions` and `transcript_insights`.

The first key records which skill won and why the comparator chose it. It holds four fields:

```json
"comparison_summary": {
  "winner": "A",
  "winner_skill": "path/to/winner/skill",
  "loser_skill": "path/to/loser/skill",
  "comparator_reasoning": "Brief summary of why comparator chose winner"
}
```

The `winner` field carries the label of the winning side, "A" in this sample. Because the label alone does not say which skill produced the output, `winner_skill` and `loser_skill` give the paths to the winning skill and the losing skill. The `comparator_reasoning` string is a brief summary of the comparator's grounds for its choice.

The remaining five keys describe the two sides in more detail. They cover what the winner did well, where the loser fell short, how closely each run followed its instructions, which changes are suggested, and what sequence of steps each run took.